A video-editing assistant exposes every operation as a Claude API tool: trimming, color grading, captioning, audio mixing, exporting, and many more, each with a detailed schema. A request to cut ten seconds from a clip still carries all of those definitions. The developer has been thinking about a keyword filter to guess which tools to send.

Claude Platform covers this with tool search. Tools are marked with `defer_loading`, so their schemas aren't all loaded up front, and Claude searches for the ones a task needs. It fits when many or heavy tool schemas are where the cost sits.

Size decides whether it pays. Under roughly 10K schema tokens, the search step is overhead and the tools are better sent as they are. The developer totals the schema tokens first, then applies the change alone and compares pass rate and cost per task.